**Spending order in a measured latency search**

A measured latency search compares speed changes to a Claude API workload on an eval. If the budget left after reserving the final re-run can't hold the whole plan, it is spent in a fixed order, stopping where it runs out:

1. Single-request, log and count routes, caching first.
2. The quick first pass over model configurations (model x effort x thinking).
3. The first full pass of configurations still in.
4. Their later passes.
5. Changes measured alone on the eval, by expected saving.
6. Combinations, meaning sets of changes switched on together.